The identity question of `/scaffold-commerce-agent` (commerce-builder Claude Code plugin) has a three-part default for when the user skips it. The agent gets a fixed development principal, meaning the identity that requests run as, bound at session start, with a TODO naming where the principal will come from later. Time follows the server's clock. The memory-personalization flow is left unindexed until a real principal exists.